**Eulerian Marketing Platform: from measurement to activation**

Eulerian Marketing Platform is an MCP integration on the Claude marketplace, listed at claude.com/marketplace/plugins/eulerian-marketing-platform. It connects Claude directly to a user's Eulerian Technologies account, so that the user can ask about Eulerian data in plain English. The marketplace listing describes conversational access to Eulerian's marketing analytics, attribution and activation tools, and four areas appear in its one-line summary: analytics, multi-touch attribution, audience segments and campaign activation.

*Analytics.* According to the listing, Claude can query both real-time and batch analytics data across any dimension or metric. It can run flat aggregate reports, put automated reports on a schedule, and produce AI-powered insights from traffic and conversion data.

*Attribution.* The integration opens several methods to Claude: multi-touch attribution models, marketing mix modeling (MMM) with saturation curves, incrementality testing, view-augmented attribution and full customer journey analysis. Claude can also manage media categories and the configurations of real-time attribution models.

*Audiences.* Both audience segments and external segments can be built, searched and managed through Claude. The same area covers configuring the audience engine, running saved queries, syncing partner segments and managing server-side user data workflows.

*Activation.* Two kinds of activation are supported, server-to-server (S2S) and tag management system (TMS), and Claude can deploy and monitor each. It can also clone campaigns, estimate campaigns and troubleshoot activation errors. The listed activation tools include `mcp_activation_s2s`, `mcp_activation_s2s_estimate` and `mcp_activation_s2s_order` for the first kind, `mcp_activation_tms`, `mcp_activation_tms_estimate` and `mcp_activation_tms_order` for the second, and `mcp_activation_runtimeerror`.